**How to Ask Claude About Your Repositories with the GitKraken Plugin**

The GitKraken plugin from the Claude plugin marketplace links Claude to your commits, branches, pull requests and issues in every repository you work in. You use it by asking questions in ordinary language.

**Step 1: Check your platforms.** The plugin works with GitHub, GitLab, Azure DevOps, Bitbucket and Jira. Confirm that your code and your project tracking are on one or more of these five.

**Step 2: Install the plugin.** The questions below depend on the plugin being installed first.

**Step 3: Ask a question.** Once installation is done, ask Claude about your repositories and project management data. The plugin's marketplace listing suggests five prompts to try, grouped here by the kind of information each one requests.

For issues:
- "Show me issues assigned to me"

For pull requests:
- "Show me pull requests in progress"
- "What's the status of my open pull requests across all repos?"

For commits and file history:
- "Who last modified this file?"
- "Summarize recent commits on the main branch"

**Step 4: Choose the scope.** These examples range from narrow to broad. One concerns a single file, another concerns the main branch, and the question about open pull requests spans all repos, which matches the plugin's reach across every repository you work in. The listing introduces the prompts with "Try prompts like," so they are examples of the questions you can ask.